**Which AWS API carries which Claude feature on `bedrock-runtime`**

Amazon Bedrock's `bedrock-runtime` endpoint serves Claude through two inference APIs, `InvokeModel` and `Converse`. Saying that a feature works on this endpoint is often only half an answer, because some features are tied to one API, one group of models or one place in the request.

Two beta features go through InvokeModel. The first is Resumable Messages. The second is compaction on demand, which summarizes a conversation when the caller asks for it. Compaction is limited to supported models and is not reached through Converse. Anthropic's SDKs and the `ant` CLI call InvokeModel on this endpoint, and InvokeModel takes beta names from the `anthropic_beta` array in the request body rather than from a header.

User profiles follow a similar body-first rule. The user profile ID belongs in the request body, not in a header, and the request must target a model that accepts a user profile ID.

Token counting takes a different route. It is done with Amazon Bedrock's own `CountTokens` API, called from an AWS SDK, and only select models support it.

| Feature | Route | Condition |
|---|---|---|
| Resumable Messages | InvokeModel | Beta |
| Compaction on demand | InvokeModel | Beta, supported models |
| User profiles | ID in the request body | Models that accept a user profile ID |
| Token counting | Bedrock `CountTokens`, AWS SDK | Select models |

For any other feature, find its page through the Features overview and read the Availability part. Look for the entry labeled "Amazon Bedrock (`bedrock-runtime`)". That label refers to the InvokeModel and Converse endpoint, and the entry tells you whether the feature works there.